Take a gateway whose audience is `https://mcp-gateway.example.com`, serving agents from a self-hosted Claude Managed Agents server whose issuer URL is `https://agents.example.com`. Among its other checks on the signed JWT that names an agent, the gateway compares two strings and two times. The issuer URL has to be the value of `iss`, and the gateway's audience has to be the value of `aud`. A token whose expiry has been reached fails on `exp`, and one stamped with a moment later than now fails on `iat`.